Component source code, demos, blocks, and metadata are the four things that an AI assistant can access for shadcn/ui components through one plugin on claude.com. That access comes by way of a server for the Model Context Protocol, abbreviated MCP. The Claude marketplace lists this server under the name Shadcn UI, and its description names exactly those four kinds of content.